**Enable tool search, Skip WebFetch domain check, Disable bundled skills and workflows**

These three fields on the Enterprise Admin Console's **Capabilities** page (under **Desktop 3P**) affect Claude Code in the terminal. **Enable tool search** applies at a gateway, where Claude Code uses MCP tool search unless the field is off; this requires Claude Code 2.1.359 or later. **Skip WebFetch domain check** skips the domain safety check. **Disable bundled skills and workflows** turns off the skills and workflows bundled with Claude Code.